The `expansion-kickoff` skill in Anthropic's employment-legal plugin (claude-for-legal repository) begins with two loading steps in a fixed order. It first tells Claude to read the plugin's configuration file for the jurisdictional footprint, meaning the states and countries where the company has employees, and for the escalation table:

```
~/.claude/plugins/config/claude-for-legal/employment-legal/CLAUDE.md
```

Second, it instructs Claude to load the `international-expansion` reference skill and run that skill's full workflow.